Two things go to the customer after a return has been created in the single-loop version of the Tamberwick Home support desk, a made-up example: the RMA id for the return and the label link. The agent hands them over once the return exists, which means after the `start_return` tool has accepted the order instead of refusing it. This closing instruction belongs to the `returns` skill in Anthropic's GitHub repository anthropics/single-agent-loop-kit.